While building a validator for documents that describe remote Model Context Protocol (MCP) servers, Kenji reads SEP-2127 (created 2026-01-21) and finds only a high-level summary of the fields. He starts copying them into his own type definitions and wonders which definition wins when details differ.

The documents are MCP Server Cards, and their full specification is maintained outside the proposal, in this GitHub repository:

```
https://github.com/modelcontextprotocol/experimental-ext-server-card
```

There, the TypeScript file `schema.ts` is the single source of truth and defines the precise field set. The generated `schema.json` is derived from it, and so are the discovery mechanics in `docs/discovery.md`. Kenji should base his validator on that repository instead of the proposal's summary, and treat `schema.ts` as the deciding definition whenever he has a question about a field.